**When the prompt describes memory stores that are absent**

A Claude Managed Agents (beta) session on a self-hosted sandbox can have a system prompt that lists its memory stores although none was downloaded. That happens on a worker with memory support switched off, where no download and no sync takes place. Switching it off is appropriate only if no session served by that worker attaches a store. The switch is the `EnvironmentWorker` sync interval: a negative duration for Go's `MemorySyncInterval`, `null` for TypeScript's `memorySyncIntervalMs`, `None` for Python's `memory_sync_interval`.